The Claude Cookbook tutorial on Programmatic Tool Calling (PTC), published November 24, 2025, compared PTC with traditional tool calling on the Claude API by placing API calls, total tokens and elapsed time in a pandas DataFrame. In the Python code, the PTC measurements are `api_count_with_ptc`, `total_tokens_ptc` and `elapsed_time_ptc`, and the others belong to the traditional run.

```python
import pandas as pd

comparison_data = {
    "Metric": [
        "API Calls",
        "Total Tokens",
        "Elapsed Time (s)",
        "Token Reduction",
        "Time Reduction",
    ],
    "Traditional": [
        api_count_without_ptc,
        f"{total_tokens:,}",
        f"{elapsed_time:.2f}",
        "-",
        "-",
    ],
    "PTC": [
        api_count_with_ptc,
        f"{total_tokens_ptc:,}",
        f"{elapsed_time_ptc:.2f}",
        f"{((total_tokens - total_tokens_ptc) / total_tokens * 100):.1f}%",
        f"{((elapsed_time - elapsed_time_ptc) / elapsed_time * 100):.1f}%",
    ],
}
df = pd.DataFrame(comparison_data)
print(df.to_string(index=False))
```